# Troubleshooting: Get Review Case Returns 404

**Applies to:** the Claude API's beta Get Review Case endpoint, `GET /v1/compliance/review/cases/{case_id}`, which reads one compliance review case (a record of an organization's messages that Anthropic flagged and sent to the organization to review).

**Symptom:** the request comes back with a 404, although the caller expected the case to be there.

**Why the response doesn't name the cause:** three situations produce an identical 404 on this endpoint.

1. No case with that ID exists.
2. The API key used for the call can't reach the case.
3. Anthropic hasn't sent the case.

Since the second and third situations look exactly like the first, the 404 is not proof that the case is nonexistent, and inspecting the error more closely won't separate the three.

**What to check on your side:**

- *The ID.* The path parameter `case_id` is a string with the form `rvc_...`. Confirm that the value placed in the URL begins with `rvc_` and was copied in full. In a shell script, also confirm that the variable holding it is set to the intended case.
- *The key.* The endpoint can be called with an Admin API key that has the `read:compliance_review_cases` scope. Confirm which key the request actually sent, that it is an Admin API key, and that this scope is on it.

**If both look right:** any of the three situations can still be the explanation. Logs and alerts built on this endpoint should therefore describe a 404 as "missing, unreachable with this key, or not sent by Anthropic" and avoid reporting the case as simply nonexistent.